**Q: Claude Code Desktop simulator pane: no simulators found. Is there a terminal fix?**

Yes. Run this on your Mac:

```bash
xcodebuild -downloadPlatform iOS
```

The message appears in the iOS Simulator pane, a public beta feature of Claude Code Desktop on macOS, when Xcode is installed but has no iOS simulators to list. The missing piece is the iOS simulator runtime. Besides the command above, you can install it manually by downloading the runtime from Xcode's settings. The pane itself also lists the setup steps to follow and checks them off as each one completes.